To signal to an Authorization Server that it can handle refresh tokens, a Model Context Protocol (MCP) client declares that capability in its client metadata by adding `refresh_token` to `grant_types`. This is a SHOULD-level recommendation, and it applies to clients that both plan to use refresh tokens and can keep them in secure storage. The server may still decline to issue one. The guideline, called "Advertise capability," comes from SEP-2207 of 2026-02-04, a finalized historical proposal that defers to the MCP specification now in force.